**Creating a skill and looking it up in Go**

An `*anthropic.BetaSkill` value comes out of two beta calls in the Anthropic Go SDK: one that makes a skill and one that fetches a skill by ID. Making one is a POST to /v1/skills, done with `client.Beta.Skills.New`. Fetching one is a GET to /v1/skills/{skill_id}, done with `client.Beta.Skills.Get`, the only one of the pair that needs a skill ID argument.

```go
// newParams: anthropic.BetaSkillNewParams
created, err := client.Beta.Skills.New(ctx, newParams)

// query: anthropic.BetaSkillGetParams
skill, err := client.Beta.Skills.Get(ctx, skillID, query)
```